A developer at a university IT desk pipes a credential definition into the `ant` CLI through standard input. The command succeeds, yet the credential for the ticket-sorting agent ends up without the `tickets:read` scope he supplied.

This is a known trap when creating a `wag` credential for workload authorization grants (WAG), the by-request Claude Managed Agents beta on the Claude API that lets an agent call an MCP server as itself. Some `ant` releases silently discard `scope` when it arrives through standard input. The fix is to supply `auth` with the `--auth` flag:

```bash
ant beta:vaults:credentials create \
  --vault-id vlt_011CZkZDLs7fYzm1hXNPeRjv \
  --display-name Tickets \
  --auth '{type: wag, mcp_server_url: "https://mcp.example.com/mcp", scope: "tickets:read"}'
```

He substitutes his own vault ID and server URL. Since `scope` is immutable, the faulty credential has to be replaced rather than edited.